Loopback exclusions are kept when an administrator overrides only one proxy variable for the Claude Code engine in Claude Desktop on 3P (1.44121.1 or later). Swap just the proxy, and the app's loopback bypass entries remain. Swap just the bypass list while the app still provides the proxy, and your list takes the place of the app's, with the app's loopback entries added at the end. The first case is a managed `HTTPS_PROXY` and the second is a managed `NO_PROXY`, both set in the `env` block of Claude Code managed settings.